**We're picking a Claude model and effort level for production next week. Can we just take the winner from Anthropic's published cost benchmarks and skip our own eval?**

Don't skip it. Anthropic presents the comparisons in its guide to optimizing for cost and intelligence on Claude Platform as guidance, and tells developers to confirm them on their own tasks. Many of the benchmarks are public, so models might have seen the tasks during training, which can move scores and costs by different amounts for different models and settings.

Use the published results to choose candidates, such as a lower effort level or a newer model. Then run those candidates on your own workload and compare cost per completed task, not price per token, alongside quality.